**What evidence do I need before replacing several small Agent Skills with one combined Skill? Fewer Skills seems like reason enough.**

A lower count doesn't justify the merge by itself. The condition is equivalent performance: evaluations of the consolidated Skill must confirm that it performs as well as the individual Skills it replaces. Suppose a team started with `formatting-sales-reports`, `querying-pipeline-data` and `updating-crm-records` and has drafted a broader `sales-operations` Skill. Evaluate the new Skill and compare its results with those of the three originals. If the results are equivalent, consolidate into `sales-operations`. If they aren't, keep the three narrow Skills in service.